A craft brewery's production assistant is due for a round of speed work, and the lead developer has a whiteboard of ideas: clearing old content from long chats, duplicating slow calls, switching models for simple questions, and sending only new messages on follow-ups. The plan was to ship all of them together.

The last idea is a Claude API message thread, and it can't be assumed to coexist with the rest. Threads have field rules, which cover the parts of a request held fixed, and a set of features they don't support. Every latency lever in play must be checked against both.

On this whiteboard, switching models mid-conversation and sending a call twice clash with a thread. Where a thread excludes a lever the workload needs, the two are measured as alternatives. The `thread` field follows the documented request shapes and is never improvised.